**Scoring Claude's legal summaries on meaning when the wording differs**

*So here's my problem: Claude's summary of an agreement says what our attorney's reference summary says, just in different words. Is there a metric that gives credit for that?*

Yes, contextual embedding similarity is suited to that case. You create an embedding, which is a vector representation of text, for both the generated summary and the reference summary. Then you calculate how similar the two vectors are, often with cosine similarity.

Higher scores indicate that the generated summary captures the semantic meaning and context of the reference, even if the exact wording differs. That sets it apart from BLEU, which measures the precision of matching word sequences. For legal summarization on the Claude API, it is one of several candidate metrics for a pre-production evaluation.